Some members of a makerspace can't book the laser cutter, because the booking page bounces them in a circle. Whenever the Claude login returns `access_denied`, the page assumes a misclick and sends the member straight back to try again.

That assumption doesn't hold for signing in with Claude, a Beta Service that can change. `access_denied` on the redirect covers two situations: the person declined the request, or the person can't approve it. Some people can't approve any sign-in request, so another attempt gets them no further.

Replace the automatic retry with a page that does two things. It explains that the sign-in didn't complete, in wording that doesn't assume a refusal, such as "The Claude sign-in didn't finish." It also offers another way to log in, for example the makerspace's existing email-and-password form.